`The prompt to confirm went unanswered` is a Claude Code error tied to the consent prompt that asks, mid-session, whether to continue on a Fable model using usage credits. Claude Code can end the turn with it when you dismiss that prompt or it closes unanswered. On Fable 5.1 the message takes one of three forms:

```text
Fable limit reached · continuing on Fable 5.1 uses usage credits, and the prompt to confirm went unanswered · nothing was sent · answer it where this session is running, or /model to change
Fable 5.1 now uses usage credits · the prompt to confirm went unanswered · nothing was sent · answer it where this session is running, or /model to change
Claude stopped here because Fable 5.1 now requires usage credits.
```